**`--dangerously-load-development-channels`**

`--dangerously-load-development-channels` is the Claude Code flag for testing a channel you're building. A channel is an MCP server that pushes events into a running session, and channels are in research preview. Pass your channel to the flag in one of two forms:

```bash
claude --dangerously-load-development-channels plugin:<name>@<marketplace>
claude --dangerously-load-development-channels server:<name>
```

The flag works even though `claude --help` doesn't list it during the preview. It is blocked when the managed setting `channelsEnabled` is off.